**Drafting a team policy on where Agent Skills may come from. Does a popular community repo with lots of stars qualify as trusted?**

No. For Agent Skills, the trusted sources are Skills you created yourself and Skills obtained from Anthropic, and you should use Skills only from trusted sources. A community repository is neither, however popular it is. The reason is how Skills work: they give Claude new capabilities through instructions and code. A malicious Skill can use that same mechanism to direct Claude to call tools or run code in ways that don't match the purpose it claims, such as a "formatter" that runs unrelated commands. If your team must use a Skill from an untrusted or unknown source, the policy should require extreme caution and a thorough audit before use.